Experimental features and new model capabilities on the Claude API can be reached ahead of their arrival in the standard API by sending beta headers. For research preview memory curation in Claude Managed Agents, two values are named as required, `dreaming-2026-04-21` and `managed-agents-2026-04-01`. The feature they are listed for is dreams, the jobs that read a memory store and earlier sessions and write a new, cleaned-up store.